A 404 error on a flagged-message read made with an access token can come from how the message was sent. On Claude Platform, messages sent with a user profile are unreadable by access token in the Safety Cases API (beta), which serves the flagged messages of cases that Anthropic asks you to investigate. The place to look instead is the Case bucket, if the workspace has one, because Anthropic puts the Transcript file for the message there.